**I handed `ConsoleSpanExporter.new` straight to `config.add_span_processor` to print Anthropic SDK spans in Ruby. A reviewer says a layer is missing. Which one?**

The processor is missing. A console-printing OpenTelemetry setup for the Anthropic Ruby SDK uses two classes, both under `OpenTelemetry::SDK::Trace::Export`. The exporter, `ConsoleSpanExporter.new`, is passed as the argument to `SimpleSpanProcessor.new`. That processor is the object you register with `config.add_span_processor`, inside the `OpenTelemetry::SDK.configure` block:

```ruby
OpenTelemetry::SDK.configure do |config|
  config.add_span_processor(
    OpenTelemetry::SDK::Trace::Export::SimpleSpanProcessor.new(
      OpenTelemetry::SDK::Trace::Export::ConsoleSpanExporter.new
    )
  )
end
```

With this in place, each span is printed to the console. Run the block before the first Claude API call that should be traced, and load `opentelemetry/sdk` with `require` beforehand.